`git.repository_skills` controls whether a self-hosted Claude Managed Agents server points agents to the skills in an attached repository, which live in its `.claude/skills` directory. Setting it to `false` turns off that pointing and does nothing more. The skills remain readable by agents in every case. Since people with commit access can instruct the agent through those skills, check who can commit before attaching the repository.